**Before building anything bigger I want a smoke test: get one text file into Claude's Files API from Go. What are the steps, and what do I hold on to afterwards?**

Open the file, defer its close, and call `client.Files.Upload`:

```go
f, _ := os.Open("./upload_me.txt")
defer f.Close()

meta, err := client.Files.Upload(ctx, anthropic.FileUploadParams{
    File: anthropic.File(f, "upload_me.txt", "text/plain"),
})
```

The `anthropic.File` helper pairs the open file with its name and content type. Once you have checked `err`, keep `meta.ID`: it is the `file_id`, the identifier that later Claude message requests use to reference the upload. This short version discards the error from `os.Open`, so handle it in real code. No beta header is involved, provided you run Claude API Go SDK 1.65.0 or later.